**A conversation about an inventory agent on the Claude API**

Dana was building an agent on `claude-opus-5-6` that calls a stock-lookup tool and then reports back in JSON. She had set `output_config.format` with a schema for the report, and she asked Luis why that had done nothing about the invalid tool inputs that kept breaking her application.

"That setting is JSON outputs," Luis said. "It's one of two structured outputs features, and it sets the format of Claude's response. The schema you gave it applies only to Claude's direct output. Tool calls, tool results and thinking are all outside it."

"So what covers the tool calls?"

"The second feature, strict tool use. Put `strict: true` on the tool, and you get guaranteed schema validation on tool names and inputs. When bad tool inputs are the thing that breaks your code, that's the one to pick."

Dana wondered whether she had to give up her report schema to use it.

"No. Each works independently, and they also work together in one request. Your handler does need one change when both are on. Claude might call the tool first, which arrives as a `tool_use` block, or it might respond with the JSON, which arrives as a `text` block. Check the type of each block before you parse anything."

She had one more worry: the agent used thinking, and she didn't want the report schema to cramp it.

"It won't," Luis said. "Since the response schema leaves thinking alone, Claude can think freely and still hand you structured output in the final response."